**Paddle MCP server: billing and subscriptions**

The Paddle MCP (Model Context Protocol) server supports billing and subscription work, according to the Paddle plugin's listing on the Claude marketplace. A connected agent can investigate failed payments and resolve billing issues. It can also process four kinds of subscription change: upgrades, downgrades, pauses, and cancellations. The agent reaches this remote, hosted server over HTTPS.